A florist, Amira, has a holiday promotion sitting as a draft in GoHighLevel. She needs it switched on this morning and switched off again once the holiday has passed.

Both moves belong to publish-automation, a skill in the Workflow Builder for GoHighLevel plugin listed in the Claude marketplace. The listing says it puts a GoHighLevel workflow live or takes it off, after a last check and a separate yes from the user. It is meant for moments when someone says publish, activate, turn on, launch or go live with an automation or workflow, or wants to pause one. Amira can say "turn on the holiday promotion," let the last check run, and then give her yes. This matches the plugin's general rule that new workflows are saved as drafts and go live only after that separate confirmation.